Identifying potential causes of action is a task for Claims Explorer on Westlaw, not Westlaw Deep Research. Exhaustive work is redirected too: a request like "Find all cases discussing..." is a review of fact patterns that goes to Precision Research on Westlaw, while a complete list of results can go to either Precision Research or Boolean search. Claude receives these referrals from the `cocounsel-legal:deep-research` skill in the CoCounsel Legal plugin.